The `fees` setting of a TRES Finance rollup rule controls how GAS and FEE sub-transactions are treated. `EXCLUDE` drops them, `ONLY` keeps nothing else, and `INCLUDE` keeps all sub-transactions. The `tres-rollup-review` skill in the TRES Finance plugin for Claude Code notes a gotcha: `fees: ONLY` already selects both GAS and FEE, so a gas/fee rollup needs that setting alone. Adding `subtxType: GAS` on top of it is redundant, and it narrows the rule to GAS, dropping FEE.